**Staying within 4 cache breakpoints when restarting a thread**

A request that uses message threads, the Claude API beta that keeps a conversation on the server briefly, may have at most 4 blocks marked for prompt caching. A long conversation can pass that number if many turns each added a marker. Watch for this when you build a new thread from the SDK helper's params (`thread.params` in Python), because nothing is stripped on that path and all messages go out as given. Trim the `cache_control` entries yourself until no more than 4 remain.